**Q: Claude is writing regex patterns for my eval set. Quick way to score whether they're well-formed?**

Compile them with Python's built-in `re` module. In code-based grading, where program code checks the syntax of model output, the regex validator looks like this:

```python
import re

def validate_regex(text):
    try:
        re.compile(text.strip())
        return 10
    except re.error:
        return 0
```

Whitespace around the pattern is removed first, and then `re.compile()` attempts to compile it. A pattern that compiles scores 10. One that triggers `re.error` scores 0. Note that the exception to catch is `re.error`, which differs from the exceptions used by the JSON validator (`json.JSONDecodeError`) and the Python validator (`SyntaxError`).